Reset memory permanently deletes all of the memories Claude has saved from a user's chats, including project memories. It is offered alongside Pause memory when the user clicks the Generate memory from chats toggle in Settings to disable memory. Once the option is selected and "Reset memory" is clicked, the action cannot be undone. Re-enabling memory afterwards starts from scratch, and Claude won't have its previous memory.